# Decision guide: which fix fits a Claude Code failure on GitHub Enterprise Server

Organizations on Team and Enterprise plans can connect Claude Code to GitHub Enterprise Server (GHES), their self-managed GitHub instance. When something breaks, the symptom tells you whether to look at the firewall, at a runner, or at your own sign-in.

**Do reviews or Anthropic-hosted cloud sessions time out?**
Start with the firewall. Code Review, the feature that reviews pull requests automatically, and Anthropic-hosted cloud sessions both depend on reaching your instance. Confirm that the firewall accepts inbound connections to the GHES instance from Anthropic's outbound IP addresses.

**Is a session in a self-hosted environment unable to clone the repository?**
Turn to that environment's runner. The thing to check is whether the runner can reach your GHES instance.

**Does the session fail at startup with `Unable to get organization UUID`?**
Look at your credentials. This message appears when Claude Code found no claude.ai organization that it could read from them. Sign in with an account that belongs to your Team or Enterprise organization:

```
/login
```

The account matters because GHES support is limited to those two plans.

| Symptom | Where to look | Action |
| :- | :- | :- |
| Review or Anthropic-hosted session times out | Firewall | Allow inbound connections from Anthropic's outbound IP addresses |
| Self-hosted session can't clone | Runner | Verify that it can reach the GHES instance |
| `Unable to get organization UUID` | Credentials | Run `/login` with a Team or Enterprise organization account |